**Q: I'm about to start building on the Claude API, and I assumed I could call it from any country as long as I have an API key. Is that right, or are there limits on where it works?**

That assumption isn't safe to build on. Anthropic supports using the Claude API in a number of locations, which is a narrower statement than "everywhere." Before you commit to a project, confirm that the place you plan to use the Claude API from is among the supported ones.

The place to check is Anthropic's website, which is where Anthropic directs people for updates on where the Claude API is supported. If your location isn't covered when you look, check the website again in the future for updates.